A marketplace's `renames` map is followed automatically by Claude Code as of version 2.1.193. The changelog lists this as an improvement to plugin auto-rename. When the map gives a plugin a new name, Claude Code follows it and updates the user's settings so that they refer to the plugin by its new name.